A 2x gain in execution speed for features and fixes and a 10% increase in test coverage across existing codebases are the headline numbers in one of Anthropic's customer stories. The same account adds greater testing and observability coverage, along with independent end-to-end delivery of projects that once ranked lower in priority. The company behind these outcomes is CRED, a fintech platform in India that applied Claude to its software development lifecycle.